At most three documentation chunks reach Claude per question in the Level 1 (basic) pipeline of the Claude Cookbook's retrieval augmented generation (RAG) guide, dated July 2, 2024. The limit comes from calling `db.search(query, k=3)` on the guide's vector database. The `text` field of every returned chunk is concatenated, with newlines around it, into one block of context for the prompt. This step belongs to the Python function `retrieve_base`, which is called like this:

```python
documents, context = retrieve_base(query, db)
```